**Q: I'm new to this codebase. What does a stored Canopy issue have that the create payload doesn't, and which of those can I change later?**

In the Canopy build plan (Anthropic's archived riv2025-long-horizon-coding-agent-demo repository), the full `IssueSchema` extends `CreateIssueSchema` with an `id`, a string `key` such as "CAN-123", a `status` defaulting to `'todo'`, a `reporterId`, a `sortOrder` defaulting to 0, an optional `resolvedAt` and a `timeSpent` defaulting to 0. For updates, four of those fields are added as optional to a partial version of the create schema:

```typescript
export const UpdateIssueSchema = CreateIssueSchema.partial().extend({
  status: z.string().optional(),
  sortOrder: z.number().optional(),
  resolvedAt: z.string().datetime().optional(),
  timeSpent: z.number().int().min(0).optional(),
});
```

The update schema does not list `id`, `key` or `reporterId`.